Sales enablement manager Yuki has two piles of material: transcripts of sales calls and a folder of positioning papers and brand documents. She suspects that they reveal different things about how the company communicates, and she wants each pile examined in a suitable way.

The Brand Voice plugin in the Claude marketplace has a separate agent for each. The `conversation-analysis` agent analyzes sales call transcripts to extract brand voice patterns, messaging effectiveness and tone variations, and is meant for cases such as processing multiple transcripts. The `document-analysis` agent analyzes brand documents to extract voice attributes, messaging, terminology and examples, and is meant for processing multiple brand documents or cross-document pattern recognition. Yuki's transcripts fit the first agent and her folder fits the second.